# Bug Hunt: Three Faults in a Claude Base64 Image Request

This Python draft is supposed to send `image.png` to `claude-opus-5-6` through the Claude API. Look for three faults before reading on.

```python
import base64

with open("image.png") as f:
    image_data = base64.standard_b64encode(f.read())

image_block = {
    "type": "image",
    "source": {"type": "base64", "data": image_data},
}
```

**Fault 1: the file mode.** The encoder works on the file's bytes, so the file must be opened with `"rb"`.

**Fault 2: the missing conversion.** The `data` field holds a base64 string. After `base64.standard_b64encode(f.read())`, the result still has to become text through `.decode("utf-8")`. Opening in binary mode, encoding and decoding are the three steps that produce the value, and the draft got only the middle one right.

**Fault 3: an absent field.** The `source` object, which tells the API where the image comes from, has three fields in its base64 form: `type` equal to `"base64"`, `media_type` (for this file, `"image/png"`) and `data`. The draft has only two. A two-field source is the shape of the other form, where `type` is `"url"` and `url` gives the address.

The repaired program places the image block first and the question second within the user message:

```python
import base64
import anthropic

client = anthropic.Anthropic()

with open("image.png", "rb") as f:
    image_data = base64.standard_b64encode(f.read()).decode("utf-8")

response = client.messages.create(
    model="claude-opus-5-6",
    max_tokens=16000,
    messages=[{
        "role": "user",
        "content": [
            {
                "type": "image",
                "source": {
                    "type": "base64",
                    "media_type": "image/png",
                    "data": image_data
                }
            },
            {"type": "text", "text": "What's in this image?"}
        ]
    }]
)
```